**What's the difference between `/bg` and `claude --bg` in Claude Code? They look like the same thing.**

They both relate to agent view, Claude Code's single list of your sessions, but they apply at different moments. The `/bg` command takes a session that already exists and adds it to agent view:

```
/bg
```

The `--bg` flag is for starting something new. It launches a fresh session and skips the foreground entirely:

```
claude --bg [task]
```

Use `/bg` when you are in a session and want it added to agent view, and use `claude --bg [task]` when you want a new task to begin in the background from the start.